Three errors of Replace IP Allowlist (POST `/v1/organizations/ip_allowlist`) in the Claude API's beta IP Allowlist API add nothing in `details` beyond a repeated `error_code` field. For `ip_allowlist_changes_disabled` (HTTP status 403), the `details` type is `BetaIPAllowlistChangesDisabledErrorDetails`. With `ip_allowlist_busy` (409) it is `BetaIPAllowlistBusyErrorDetails`, while `ip_allowlist_version_mismatch` (also 409) uses `BetaIPAllowlistVersionMismatchErrorDetails`.